Andrei has one free afternoon to submit his chess-club scheduling server to the Claude Connectors Directory, and he doesn't want to stall midway hunting for files. He asks a teammate what to collect first.

Before opening the developer portal at claude.ai/directory/manage, a connector author should have these ready:

* the documentation URL
* the privacy policy URL
* the connector's icon
* carousel screenshots, if the submission is an MCP App, which is a remote MCP server that surfaces interactive UI

Andrei's server only offers tools and has no interactive UI, so he skips the screenshots. With the two URLs and the icon at hand, and signed in on a paid Claude plan, he opens the portal, selects **Submit new**, and chooses **MCP connector**.